A solo developer published a meeting-notes plugin to the Claude directory and has been guessing at its popularity from the occasional thank-you email. He'd like to know whether anyone uses it and whether it works for them.

The plugin's page in the developer portal at claude.ai/directory/manage has a **Usage** tab once the plugin is published. It shows how many accounts install and use the plugin, which version those accounts are on, and whether the plugin loads and its MCP servers respond without errors. The portal is open to the people who can submit to the directory.

On his first visit he should check the label. Until usage is recorded for a plugin, the tab is marked **Preview** and the numbers on it are samples. For a connector, the counterpart is a health badge and usage metrics.